Two teammates both have something occupying port 3000. Lena's preview comes up on another port, while Arjun's server never starts. Neither has written anything about port conflicts.

Both are seeing the default behavior in the Claude Desktop Code tab, v2.37337.0 or later. When `autoPort` isn't set in `.claude/launch.json` and the preferred port is taken, the server gets the next free port, as it would with `"autoPort": true`. The one exception is that the server stays stopped when all three conditions hold:

* It starts through an `npm`, `yarn`, `pnpm`, or `bun` script.
* That script hardcodes the preferred port, or Claude can't inspect the script.
* The port isn't passed in `runtimeArgs`.

Arjun's `pnpm` script hardcodes 3000 and his `runtimeArgs` has no port, so he meets all three. Lena's script has no fixed port.